MCP tunnels link Claude to Model Context Protocol (MCP) servers in a private network, and they open their connections from the inside. Because each connection starts within your own network, your firewall needs no inbound rules for the tunnel. The feature is available in Claude Enterprise and is in research preview on Claude Platform.